Hana's team uses Docker tooling daily. She wants Claude Code to run behind a virtual machine boundary with Docker available inside it, and she asks whether Anthropic ships such a tool as part of Claude Code.

The product she is describing comes from Docker. Docker Sandboxes is a standalone Docker product that can run Claude Code in a microVM with its own Docker daemon. That places it among the virtual machine options for isolating Claude Code, the category with the strongest separation: a VM has its own kernel and, in microVM deployments, its own virtualized hardware. It is separate from Claude Code's built-in sandboxed Bash tool, which restricts shell commands on the host. Docker documents the product at https://docs.docker.com/ai/sandboxes/. As with every approach, a session that can reach the network can leak data Claude can read.